Telling which Claude Code version produced a given OpenTelemetry metric or event takes an extra setting, because the version isn't among the default attributes. The session entrypoint is left out by default in the same way. The version appears once `OTEL_METRICS_INCLUDE_VERSION` is `true`, and the entrypoint appears once `OTEL_METRICS_INCLUDE_ENTRYPOINT` is `true`. In a `settings.json` file, both go under the `env` key:

```json
{
  "env": {
    "OTEL_METRICS_INCLUDE_VERSION": "true",
    "OTEL_METRICS_INCLUDE_ENTRYPOINT": "true"
  }
}
```